**Q: We ship five separate apps under one Apple team. Is it smart to group them all in one App Attest registration for Claude?**

They fit. An app integration, the App Attest registration you create in the Claude Console, takes an Apple Developer Team ID and at least one bundle ID, up to a maximum of 32.

The trade-off appears when you revoke. Revocation applies to the whole integration: it covers every bundle ID listed in it, and it is permanent. With all five apps in one integration, revoking it to stop one app cuts off the other four as well. If you want to be able to stop an app on its own, give it its own integration.